**Keeping non-ASCII characters intact in a Claude Code PowerShell hook**

Assistant text containing non-ASCII characters survives a trip through a PowerShell hook script when the console's input and output encodings are both set to UTF-8 before anything is read. After that step, a markdown-stripping script parses stdin with `ConvertFrom-Json`, applies two `-replace` operations to the batch's `delta`, and prints `hookSpecificOutput`. The full script for Claude Code's MessageDisplay event is:

```powershell
[Console]::InputEncoding = [Console]::OutputEncoding = [Text.UTF8Encoding]::new($false)
$batch = [Console]::In.ReadToEnd() | ConvertFrom-Json
$text = $batch.delta -replace '\*\*', '' -replace '`', ''
@{
  hookSpecificOutput = @{
    hookEventName = "MessageDisplay"
    displayContent = $text
  }
} | ConvertTo-Json
```